Module Map, stored as `module-map.md`, is the file that the Zoom plugin's Electron API Reference recommends for navigating quickly by feature area. The Zoom plugin is a partner-built Claude plugin in Anthropic's knowledge-work-plugins GitHub repository, and the Electron API Reference belongs to its Meeting SDK skill. The pointer appears in that reference as a relative Markdown link:

```markdown
Use [Module Map](module-map.md) to navigate quickly by feature area.
```